**Code Alignment Check (Prior Authorization Review skill, Step 7)**

Step 7 of the Intake & Assessment subskill in the anthropics/healthcare Prior Authorization Review skill is the Code Alignment Check. It takes the ICD-10 diagnosis codes submitted with the request and compares them with the codes the coverage policy covers, read from `lcd_details['covered_icd10_codes']`. The method is a set comparison: the intersection gives the covered codes and the difference gives the non-covered codes.

```python
submitted_codes = icd10_codes
policy_covered_codes = lcd_details['covered_icd10_codes']

# Simple set comparison
covered = set(submitted_codes) & set(policy_covered_codes)
non_covered = set(submitted_codes) - set(policy_covered_codes)
```